**I added MCP deny rules. How can I tell they worked?**

Start a session on your Claude Code self-hosted environment (public beta on Team and Enterprise plans) and ask Claude to list its MCP tools. When a tool is denied, Claude Code takes it out of Claude's context altogether, so it won't appear in the answer. For example, after denying all three names of Claude Code Remote, the MCP server Anthropic's control plane attaches to cloud sessions (`mcp__Claude_Code_Remote`, `mcp__claude-code-remote` and `mcp__bf7c680d-5fdc-5ef4-b4a0-abadb619bf0a`), that server's tools should be absent from Claude's list.